Five sentences is the limit on a device diagnostics report in the Tamberwick Home support desk, a fictional example in Anthropic's single-agent-loop-kit repository. Within that space the agent has to give three things per error code: the code itself, its meaning and its fix. Pasting lines from the device log is ruled out. The rules are written in `examples/support-desk/app/prompts/diagnostics.md`, part of a router-and-six-subagent system that was left with its gaps for auditing and that the README says not to copy as a starting point.